**Which Claude models on Amazon Bedrock can I use with every routing prefix, Japan's included?**

Eight models on the `bedrock-runtime` endpoint take all five inference profile prefixes: `global`, `us`, `eu`, `jp` and `au`. A prefix goes before the base model ID, with a period between, and sets where AWS routes the request.

| Model | Base ID |
|---|---|
| Claude Opus 5.5 | `anthropic.claude-opus-5-5` |
| Claude Opus 4.8 | `anthropic.claude-opus-4-8` |
| Claude Opus 4.7 | `anthropic.claude-opus-4-7` |
| Claude Sonnet 5.5 | `anthropic.claude-sonnet-5-5` |
| Claude Sonnet 4.6 | `anthropic.claude-sonnet-4-6` |
| Claude Sonnet 4.5 (deprecated) | `anthropic.claude-sonnet-4-5-20250929-v1:0` |
| Claude Haiku 5.5 | `anthropic.claude-haiku-5-5` |
| Claude Haiku 4.5 | `anthropic.claude-haiku-4-5-20251001-v1:0` |

For example, `jp.anthropic.claude-sonnet-5-5` calls Claude Sonnet 5.5 through the `jp` profile.